**Q: Before I add the Hanover Park plugin to Claude, which tools does it actually expose, and how many are there?**

The Hanover Park plugin in the Claude marketplace, which connects Claude with a user's investment data in Hanover Park, provides 12 tools:

- get_capital_activity
- get_fund_performance
- get_investor
- get_kpi_collection_status
- get_kpi_values
- get_portfolio_company
- get_user_context
- list_investors
- list_portfolio_companies
- get_management_fees
- get_chart_of_accounts
- get_profit_and_loss

Ten of the names begin with get_, and the remaining two, list_investors and list_portfolio_companies, begin with list_. Two of the twelve have KPI (key performance indicator) in their names: get_kpi_collection_status and get_kpi_values.